**Q: My chat widget opens with a canned "Hi, how can I help?" from the bot. Can that greeting be the first entry in the history I send to the Claude API?**

No. The first item in the Claude API `messages` list must have the role `user`, so an `assistant` greeting can't come first. Start the list with the person's first message. Standing instructions can go in the separate `system` parameter, as in this Anthropic Python SDK call:

```python
import anthropic

client = anthropic.Anthropic()
response = client.messages.create(
    model="claude-opus-5-6",
    max_tokens=1024,
    system="You are a helpful assistant.",
    messages=[{"role": "user", "content": "My name is Alice."}],
)
```

Check this too if you trim old turns from a long history: the entry left at the front still has to be a `user` message.